**Worked Example: A Literature Review with Claude for Education**

Dara, a graduate student in ecology, uses a university-sponsored Claude for Education account to prepare a literature review.

**Setting up.** Dara begins with Projects, the feature for creating and organizing multiple related conversations around a shared knowledge base. One project holds the thesis work, with separate conversations for reading, methods and drafting.

**Loading material.** The plan's enhanced context window, meaning the amount of material Claude can take in, allows uploads of hundreds of pages of text. Dara uploads journal articles as PDFs, a chapter draft as a DOCX file and field measurements as a CSV file. TXT, HTML and other formats are accepted too.

**Research help.** Dara asks Claude to help analyze the papers, find gaps in the literature review, generate research questions from the topic and suggest methodological approaches.

**Writing help.** In the drafting conversation, Claude helps outline the chapter, gives feedback on Dara's draft, suggests improvements to clarity and structure, and assists with citations and the bibliography.

**A setback.** After Dara attaches several more long papers to one prompt, a length limit error appears, because the prompt exceeds the available context window. Two remedies exist: shorten the prompt or attachments, or start a new conversation. Dara removes some attachments and sends the prompt again.

**The boundary.** Throughout, Dara follows the university's academic integrity policies. Claude can help with understanding material and improving work, but it should not be used to complete assignments that Dara is expected to do independently.